The hiring-screener skill in Anthropic's small-business plugin lists current or prior salary as off-limits because it perpetuates existing pay gaps and is unlawful to ask about in many states. Arrest records, and convictions unrelated to the role, are excluded as heavily regulated matters that the owner's counsel handles, not the skill. "Culture fit," "vibe" and "seems like one of us" are excluded too, described as the place "Where unexamined preference hides."